Three sets of content are worth exporting before a Claude Enterprise organization removes a project in claude.ai's new projects experience: sessions, attachments, and the project owner's chats. The owner's chats come from the Compliance API's List chats endpoint, with `user_ids[]` set to the owner's ID and `project_ids[]` omitted. An export of listed sessions may be incomplete, because some older sessions can be missing from that list yet still be removed by Delete project.